**Q: I'm counting `github_token_import` events to see how many people brought a personal GitHub token into Claude Code. One event equals one imported token, correct?**

A: No, that will overcount whenever an attempt doesn't succeed. In the Compliance API, `github_token_import` records that a user attempted to import a personal GitHub access token for use with Claude Code. The outcome is in the event's `result` field, which indicates whether the import was imported, rejected, or failed. Fetch the events from the activity feed, then check `result` on each one and count only those whose outcome is imported:

```
GET /v1/compliance/activities?activity_types[]=github_token_import
```

A page can hold fewer than `limit` activities while `has_more` is `true`, so page until it is `false`.